**`references unknown upstream` during a Claude apps gateway rollback**

`references unknown upstream` is the error that stops the Claude apps gateway from starting when an `upstream_model` key or a pricing override still names an upstream that was removed. It can come up while preparing a rollback to a gateway earlier than v2.1.314. Before that rollback, delete each upstream that has a `groups` list along with every key or override naming it, and leave at least one upstream in place. Deleting just the `groups` key is unsafe, because the upstream then becomes open to every developer.